**Q: We're sketching a table to hold what comes back when we list local sessions from the Claude Compliance API. What does a single session record look like?**

Anthropic's sample response for `GET /v1/compliance/apps/sessions/local` contains this session object:

```json
{
  "type": "compliance_local_session",
  "id": "clls_eyJ2IjoxLCJvIjoiOWEx…",
  "organization_uuid": "9a1e0000-0000-0000-0000-000000000000",
  "workspace_id": "wrkspc_01SvYKoWVRVHoEbwESNvzYdR",
  "user": {
    "id": "user_01GpKpLmNoPqRsTuVwXyZaBc",
    "email_address": "engineer@example.com"
  },
  "product_surface": "cowork",
  "created_at": "2026-07-09T14:02:11Z",
  "updated_at": "2026-07-09T15:47:33Z"
}
```

It has eight top-level fields: `type` (set to `"compliance_local_session"`), `id`, `organization_uuid`, `workspace_id`, `user`, `product_surface`, `created_at` and `updated_at`. The `user` value is a nested object with `id` and `email_address`.

Leave room for `tags` and `truncated` too, which the endpoint defines although the sample omits them. Allow nulls in `workspace_id`, `product_surface` and `user.email_address`.